stakeholder-map is a skill in the Endgame plugin for Claude that can either build a new stakeholder map or update an existing one. The map can be for an account, an opportunity, a renewal, an implementation, a buying committee, an executive relationship or a deal team. The skill is meant for questions such as who is involved and who to engage.